**The last chance to change the split**

Before the first round of edits, there is one window in which the division of eval cases for a Claude app can still be redone. It opens once the untouched app has been scored in the baseline run. A gap between the mean train score and the mean test score that exceeds noise means the cases should be drawn again ahead of round 1. Means that agree within noise pass this post-baseline check, and from then on the train/test split is not altered.